**Design note: context editing and the prompt cache in a coding agent**

Our agent calls `claude-opus-5-6` through the Claude API's Python SDK, using a text editor tool and a web search tool named `web_search`. It relies on prompt caching, which lets requests reuse a cached prompt prefix. Context editing (beta header `context-management-2025-06-27`) affects that cache differently for each strategy.

**Tool results.** Every time `clear_tool_uses_20250919` removes content, cached prefixes become invalid and cache write costs follow. The rewritten prefix is then reusable by the requests after it. Small clearings may not repay the invalidation, so we set `clear_at_least`, which guarantees a minimum token count per clearing:

```python
tool_edit = {
    "type": "clear_tool_uses_20250919",
    "trigger": {"type": "input_tokens", "value": 30000},
    "keep": {"type": "tool_uses", "value": 3},
    "clear_at_least": {"type": "input_tokens", "value": 5000},
    "exclude_tools": ["web_search"],
}
```

This entry goes in `context_management["edits"]`. Clearing begins past 30,000 input tokens, three tool uses are kept afterward, and a clearing removes no fewer than 5,000 tokens. `exclude_tools` accepts a list of tool names. We list `web_search` so that it is exempt while text editor results remain eligible for removal.

**Thinking blocks.** With `clear_thinking_20251015`, the cache outcome follows from whether blocks stay or go. Retained blocks preserve the cache, which permits hits and lowers input token costs. Cleared blocks invalidate it at the point of clearing. The strategy's `keep` parameter is therefore where we choose between cache performance and available context window.